Half an hour of searching package registries has turned up no installer. A developer building a warehouse-robot diagnostics chat wants the utility that generates tunnel certificates, and he is about to write the certificate commands by hand.

No separate download is involved. For MCP tunnels on Claude Platform (research preview; access is by request), the setup component is a binary named `setup` that ships inside the `mcp-proxy` image. Docker Compose users call it with this pattern:

```bash
docker compose run --rm setup <subcommand>
```

The subcommand is `init` for provisioning a tunnel or `renew-cert` for a new server certificate, as in `docker compose run --rm setup renew-cert`. Both subcommands require an `--output` destination, such as `dir:/path`, when they run outside a Kubernetes pod. Helm users rely on the chart's hooks and CronJobs to run the same binary. The certificates that it generates meet the tunnel's certificate requirements automatically.